Connected tools extend what Claude Tag can do in a workspace channel. When an admin connects a tool to a channel, such as a codebase, CRM, data warehouse or tracker, Claude can read from that tool and act in it from the same thread. To see what Claude can reach at any time, ask in the channel:

```
@Claude what tools can you use in this channel?
```